**Telling slow work from a stalled session in the TypeScript Agent SDK**

A long tool call produces no final result for a while, so an application built on the TypeScript Agent SDK (`@anthropic-ai/claude-agent-sdk`) needs another sign of life. That sign is `SDKToolProgressMessage`, which has `type: "tool_progress"` and arrives periodically while a tool executes. Every such message includes `tool_use_id`, `tool_name`, `parent_tool_use_id` (a string or `null`), `elapsed_time_seconds`, `uuid` and `session_id`. The fields `task_id`, `heartbeat`, `subagent_type` and `subagent_retry` are optional.

A heartbeat is a `tool_progress` message with `heartbeat: true`. Claude Code sends one every 30 seconds while a tool call runs in the main conversation, with the tool name and the elapsed seconds, so a long-running call can be distinguished from a session that has stalled. The field needs Agent SDK v0.3.214 or later. Tool calls made inside a subagent produce no heartbeats, and before Claude Code v2.1.257 a foreground Agent tool call produced none either.

Hooks can be slow too. From Agent SDK v0.3.323, a heartbeat with a `tool_use_id` beginning with `hook-` reports a long-running hook instead of a tool call, and `tool_name` then holds the hook event name, for example `PreToolUse`.

The end of a hook has its own message. `SDKHookResponseMessage`, with `type: "system"` and `subtype: "hook_response"`, is emitted once the hook finishes executing:

```typescript
type SDKHookResponseMessage = {
  type: "system";
  subtype: "hook_response";
  hook_id: string;
  hook_name: string;
  hook_event: string;
  output: string;
  stdout: string;
  stderr: string;
  exit_code?: number;
  outcome: "success" | "error" | "cancelled";
  uuid: UUID;
  session_id: string;
};
```

`outcome` is always present, while `exit_code` may be missing, so code that reports the result should handle a message without an exit code.